**`message_stop` in a stream with strict tools**

For a Claude API client that streams responses with strict tools (`strict: true`), the `message_stop` event is one of two checks to pass before executing anything. The stream has to end with `message_stop`, and the stop reason has to be `tool_use`. Neither check is sufficient alone. When the response stops for another reason, or an `error` event arrives, the last call might be incomplete. Under those endings even a `tool_use` block that was closed is not safe to run.